# Where seat purchases and upgrades appear in the Compliance API

Buying seat tiers on a subscription and upgrading them share a single activity type in the feed at `GET /v1/compliance/activities`. The desired quantity for each item type is given in `item_allocations`, a map from item type to number, when that field has a value; it can be `null` or missing. The type to filter on is `seat_tiers_purchased`:

```
GET /v1/compliance/activities?activity_types[]=seat_tiers_purchased
```